**Catalog, metadata, results and server tools from MSCI**

A catalog, metadata, results and reference docs give their names to four tools that MSCI lists for Claude: `get_rai_catalog`, `get_rai_metadata`, `get_rai_results` and `get_rai_reference_docs`, all marked `rai`. Instruction guidance, server info and server auth name three others marked `at`, which are `read_at_instruction_guidance`, `get_at_server_info` and `get_at_server_auth`. Both groups, seven tools together, are part of the MSCI Connector in the Claude marketplace.